**Can an Anthropic session on my EFS bucket label itself with any name it likes?**

*I'm curious what stops an arbitrary label, and what else the caller must present.*

No. In a customer-held Amazon S3 bucket for Claude Platform's Enterprise Frontier Safeguards (EFS), the label is the source identity, which names the session's job and is recorded by CloudTrail. The trust policies allow `sts:SetSourceIdentity` with three values per role:

- Transcripts role: `anthropic-efs-transcripts`, `anthropic-efs-transcripts-removal`, `anthropic-efs-transcripts-check`
- Review role: `anthropic-efs-review-cases`, `anthropic-efs-review-responses`, `anthropic-efs-review-removal`

The caller must also supply the right `sts:ExternalId` before either role allows `sts:AssumeRole`. The value is `anthropic-efs:${OrganizationId}:${UserProfileId}` when the stack has a user profile ID, and `anthropic-efs:${OrganizationId}` when it has none.